To let an analyst in your Claude Platform organization use only the playground in one workspace, add them to it with the Workspace User role. In the Claude Console, you select that role together with the workspace and the organization member after clicking **Add to workspace**, then click **Add to workspace** once more to confirm. All of this happens on the Members page, `platform.claude.com/settings/members`.